**I coach a team and have no interest in finance. With that name, the Claude Financial Data Analyst is only good for money data, right?**

Not according to its README, which says the assistant is primarily designed for financial analysis but can be adapted to other applications. Sports performance tracking is one of five it suggests: uploading athlete performance data, visualizing key metrics and analyzing trends in team statistics. The others are environmental data analysis (such as climate trends and pollution levels), social media analytics (engagement, follower growth and comment sentiment), educational progress tracking (student performance and teaching method comparisons), and health and fitness monitoring using personal data from wearables, such as steps, heart rate and sleep patterns. These are presented as adaptations of Anthropic's Claude Financial Data Analyst quickstart.